Consider an assistant whose real users mostly trigger replies with no `thinking` block. Its conversations are replayed on the Claude API to look for preserved-thinking breaks, where edits to earlier turns invalidate later reasoning, and none appear. Writing "passed" would be wrong, because the code that builds the requests has hardly been tested. What the run established is that this traffic seldom meets the check, and the report should record it as a finding about exposure.